**SMART v2 scope syntax**

SMART v2 is the current standard for writing scopes in SMART on FHIR, the OAuth 2.0-based authorization framework for FHIR APIs. As set out in the fhir-developer skill of Anthropic's Claude for Healthcare plugin, each scope joins three parts: a context, a resource type or wildcard, and a string of single-letter permissions.

```
<context>/<resource>.<permissions>

context: patient | user | system
resource: Patient | Observation | * (wildcard)
permissions: c (create) | r (read) | u (update) | d (delete) | s (search)
```